With `platform = "bedrock"`, `aws_account_id` acts as a check on the credentials of the Anthropic Terraform provider. For Claude Managed Agents on Amazon Bedrock, the provider signs each request with AWS credentials, drawn from the default AWS credential provider chain or from the profile that `aws_profile` names. If those credentials aren't from the account in `aws_account_id`, the provider stops. A block containing `aws_account_id = "123456789012"` runs only with credentials that belong to account `123456789012`.